An interview-scheduling startup has a bug report: a recruiter clicked once, the request was retried, and the candidate received two invitations. The same service also handles incoming notifications from Zoom, which makes the fault hard to trace. Kenji, the tech lead, wants ground rules for the rewrite.

Two core rules in the Zoom plugin's High-Volume Meeting Platform pattern apply. The first is "Keep command and event planes separate." The command plane is the side that sends create requests to the Zoom REST API, and the event plane is the side that receives webhooks. The second is "Require idempotency keys on all meeting-creation requests." An idempotency key identifies a request so that a repeat can be recognized, and the plugin's architecture gives the Command Service an Idempotency Store. The rule covers all creation requests, so Kenji should exempt none. The plugin is a partner-built Claude plugin.